A screen share in the Zoom Video SDK for Web does not always end because the sharer chose to stop: the host can force it to end. An app that tracks whether its user is sharing needs to learn when that happens, for example to switch a "Stop Sharing" button back to "Share Screen". The Zoom plugin in Anthropic's knowledge-work-plugins repository points to the `passively-stop-share` event for this case, and its React component subscribes to it and later unsubscribes.

```typescript
client.on('passively-stop-share', handlePassiveStop);

// On cleanup
client.off('passively-stop-share', handlePassiveStop);
```